Adding one tool to a Claude Managed Agents agent means sending the complete list, with the existing tools and the new one together, because an array holding only the new entry becomes the agent's entire tool set. This overwrite behavior is called full replacement. In the beta Update Agent endpoint, `POST /v1/agents/{agent_id}`, it applies to `tools`, `mcp_servers`, `skills`, `multiagent` and `execution_identity`. By contrast, `metadata` is patched key by key.